**Cloud-by-cloud view of Mythos and automatic summaries**

*Could someone lay out which Claude Mythos versions get token-triggered summarization on the AWS and Google hosts? I keep mixing them up.*

The feature is threshold compaction (beta), and Mythos coverage differs on each of these four platforms:

| Platform | Mythos models listed |
| --- | --- |
| Amazon Bedrock | Claude Mythos 5.1, Claude Mythos 5 |
| Amazon Bedrock (bedrock-runtime) | Claude Mythos 5.2, Claude Mythos 5.1 |
| Claude Models on Google Cloud (Anthropic managed) | Claude Mythos 5.2, Claude Mythos 5.1, Claude Mythos 5 |
| Claude Platform on AWS | None |

Claude Mythos 5.1 is the one version shared by both Bedrock listings. Claude Mythos 5 is absent from bedrock-runtime, and Claude Mythos 5.2 is absent from the other Amazon Bedrock listing.